A single manual step in claude.ai is enough to learn an ID that your automation can then use with other Bundles for Claude in Slack. Record a Bundle's `plugin_ids`, add the plugin to it in claude.ai, fetch `plugin_ids` again and note the new entry. Choose a Bundle that is meant to run the plugin. This before-and-after read is the way to find the ID of an Anthropic-published plugin for Claude Tag Bundles, which load plugins into Claude's sessions. The reads use the Claude Tag API, in beta and limited to Claude Enterprise organizations.